**Q: What is Figma, and what does it have to do with Claude?**

Figma is the collaborative design and development platform where teams create digital products, from initial concepts through to shipped experiences. Anthropic's customer case study lists it as a large software company in North America and names the Claude Platform as the Anthropic product it uses. The main connection is Figma Make, a Figma product powered by Claude. According to the case study, having Claude behind Figma Make lets teams quickly turn ideas and static mockups into fully functional, interactive software.